**Q: I use Claude for Manufacturing for two companies. If I forget to say which one I mean, will it guess, or mix their open RFQs together?**

Its rules forbid both. The plugin's `shared/replies.md` tells skills to ask which plant before reading any page when there is more than one `Plant setup:` page and no company is named. A company's open work is the page titled exactly `Open work: <company>`, using the same company string as its setup page, and two companies' open work is never merged.

If no setup page exists at all, the skill still creates the Open work page and titles it from the company you name. If you name none, it asks. It never uses "unnamed plant" as the title.